**How to Drive AI Adoption the Way IG Group Did with Claude for Work**

These steps follow the approach that IG Group, an online trading and financial services company, took when introducing Claude, as recounted in Anthropic's case study. The outcomes are IG Group's own.

1. **Plan in phases and set a target.** IG Group built a phased implementation plan running from December to April. It came with tiered training programs and specific adoption targets, and the aim was at least 60% adoption across the organization.

2. **Study adoption patterns and act on them.** IG Group compared teams whose managers actively used Claude with teams that relied solely on individual champions. Team-wide adoption rates were significantly higher in the first group.

3. **Train managers first.** That finding led IG Group to concentrate on training and engaging managers before others, a move that sped up adoption across departments.

4. **Give non-technical staff access.** Olga Pirog, who leads IG Group's Data and AI transformation team, said Claude's natural conversation style made adoption seamless for non-technical stakeholders who might struggle with typical AI interfaces. In her words, "There's no complex setup or extensive training needed—once we provide access, teams intuitively understand how to interact with it and start getting value immediately."

5. **Let executives work through a real workflow.** To show leaders what Claude could do, the team designed a structured exercise that took executives through a complete business analysis workflow, from brainstorming to presentation. Pirog said the executives watched Claude turn a days-long process into one of under two hours, and that the hands-on experience immediately expanded their vision of AI's potential across the business.